**Which scheduled routines does oncall-kit set up, and does the order matter?**

The order is specified, in keeping with the goal of going live narrowest first. In Phase 4 (Install), the `oncall-setup` skill in Anthropic's oncall-kit has Claude generate the routine messages from `templates/routines.md`, filling in real channel names, cadences and the tool bindings from `STACK.md`. They come in this sequence:

1. Handoff, which is read-only.
2. Morning sitrep, which is read-only and included only if the team chose it.
3. Alert investigation, which posts diagnoses.
4. Weather, which is opt-in and event-gated, and included only if the team chose it during the Phase 2 interview.